**Q: I retrieved an environment through the Claude API and looked for "cloud" in the top-level `type`, but it says `"environment"`. Am I reading the wrong field?**

Yes, look inside `config`. In the example response of the Claude API's beta Get Environment endpoint (`GET /v1/environments/{environment_id}`), the outer `type` is `"environment"`, and the cloud marker is `"type": "cloud"` within the `config` object.

That example's `config` has three members:

- `type`, with the value `"cloud"`.
- `networking`, an object with fields such as `allowed_hosts`.
- `packages`, an object with arrays such as `pip` and `npm`.

The two nested objects have `type` fields of their own (`"limited"` and `"packages"` in the example), so use the full path `config.type` when you check for a cloud environment.